**Q: I've built document pipelines before, and I always want a way to evaluate them. Does the Extend plugin for Claude expose anything for that?**

It does. The tool list for Extend, a document-processing plugin in the Claude marketplace, includes three evaluation tools: `create_evaluation_set`, `add_evaluation_items` and `delete_evaluation_item`. One name refers to the evaluation set itself and the other two refer to evaluation items. Note the exact spelling, since the add tool uses the plural `items` while the delete tool uses the singular `item`. Extend's listing also says that users can build and test reusable extractors, classifiers and workflows on real documents before running them at scale in their Extend workspace.